The `supplier-quote-request` skill in Claude for Manufacturing builds the RFQ (request for quote) package that goes out to suppliers. The package holds the drawing and specification at the verified current revision, the demand picture (history, open demand and forecast volume), the quality clause list at its current revision, and commercial terms taken from the plant's standard. It also specifies a response schedule and a mandated response format, so that the returned bids are comparable by construction.